The Common Room plugin's manager-report skill offers to save a list as a segment when a drill-down into individual actions gives the manager something worth acting on. Claude collects the `recordId`s from the rows, paging with the cursor until the list is complete. It creates the segment with `commonroom_create_segment`, using no filter, an `entityType` of `contact` or `organization` to match the records, and a name taken from the report and window. It then adds records with `commonroom_update_object`, up to 100 per call. Contacts and organizations stay separate, since one segment holds one record type.